An operations engineer logs every file that his configuration agent saves. He needs each entry to say whether the file was brand new or replaced an older one, and his workaround lists the directory before and after every run.

In the Claude Agent SDK for Python, the output of the `Write` tool, which saves content to a file, already answers this. Its `type` key is `"create"` when a new file was made and `"update"` when an existing file was overwritten. `filePath` names the file and `content` holds what was written. An optional boolean, `userModified`, says whether the user edited the proposed content before accepting it.

```python
def log_write(output: dict) -> str:
    verb = "created" if output["type"] == "create" else "overwrote"
    note = " (edited by user)" if output.get("userModified") else ""
    return f"{verb} {output['filePath']}{note}"
```

Since `userModified` is optional, the function reads it with `.get()`.